**Why an automatic GKE upgrade can break Managed Agents sandboxes**

Sandbox pods for self-hosted Claude Managed Agents can stop working after Google Kubernetes Engine (GKE) upgrades a cluster automatically. The risk applies to installs made before GKE 1.36.3-gke.1767000, which use the `v1alpha1` API of the Agent Sandbox add-on. The exposed range starts at 1.35.2-gke.1269000, since that is the lowest GKE version on which the Agent Sandbox add-on is available for this deployment.